A small bakery chain wants a slide-deck generator's Claude features but didn't qualify in screening. The developer's shortcut is to send its requests anonymously through the workspace that approved clients already use.

Claude Platform's rules for Enterprise Frontier Safeguards (EFS) call for something else. A customer who isn't eligible, or who gets neither EFS nor zero data retention (ZDR) from the platform, still has a user profile. Create one if it's missing, but don't mark it as eligible. Each request carries the profile's ID and goes through the workspace without EFS. Never use the workspace with EFS on: EFS applies to every request there, and the platform's bucket holds its safety data.

If Access Transparency is on for the non-EFS workspace or the whole organization, Anthropic can refuse these requests, so ask the Anthropic account team before sending them.